**My understanding is that I can check an answer from AngelList MCP against the original paperwork. Correct?**

That matches what AngelList says. Its listing in the Claude marketplace states that every answer from AngelList MCP "comes with a path back to its source," and that you can ask for the underlying document to verify it "on your terms." So a fund manager who gets a figure in Claude can follow up with a request for the document behind it and read the record directly. The AngelList plugin's tool list includes two tools named for documents, `get_document` and `download_document`. The traceability claim comes from AngelList's own listing.